**Q: The prompts for our Claude eval were written by one person and the scoring code by another. What could go wrong?**

The two can drift apart, so that the grader rewards something other than what the prompt asks for. Suppose the prompt requests "at least X" and the scoring code passes only outputs with strictly more than X. An output with exactly X obeyed the instruction and still fails. Or the prompt asks for an explanation while the grader checks nothing but the number, so the explanation goes unscored. Mismatches like these penalise models that follow instructions. Read each prompt beside its grading logic and confirm that they agree on what counts as success.